A chat message from a coworker says to "turn on the telemetry option, version zero point thirty-three," and the developer of a parking-garage help kiosk is unsure how to type it. He wants each Claude call from the kiosk's Rust backend to show up in the team's request traces.

The Cargo feature in the Anthropic Rust SDK (beta) is named exactly `opentelemetry-0_33`. A hyphen comes before `0`, and an underscore, not a dot, comes before `33`:

```bash
cargo add anthropic --features opentelemetry-0_33
```

With that optional build switch on, the SDK emits an OpenTelemetry span, a trace record of one operation, for each request. The spans go to the OpenTelemetry tracer provider that the application registers, so the backend has to register one. The `telemetry` entry in the reference at https://docs.rs/anthropic shows the setup.